**The "Shared" button: stopping sharing of a Claude artifact**

"Shared" is what a Claude artifact's "Share" button reads once the artifact is shared. Click it, open the menu next to "Copy link" that shows who can open the artifact, and choose "Only people invited," which then reads "Only you" if you haven't invited anyone. People you added or invited keep access until you open their access level and select "Remove" (press Tab to reach it by keyboard). Deleting the chat where you made the artifact may not stop sharing; delete the artifact to be sure. Sharing settings can't be changed in Claude for iOS or Android.